Juan Olloniego, Head of Engineering at BrainLogic, described how Claude was added to Zapia, the company's AI assistant for Latin American consumers. In Anthropic's case study he said, "Integrating Claude into our platform was quick, required minimal prompt engineering and had high-quality outputs." He put the time involved at a couple of days plus testing and concluded that the integration "worked out of the box."